**Question:** My agent's conversations fill up with stale tool output and old thinking blocks. Must I prune all that by hand, or does the Claude Platform offer something automatic?

**Answer:** Look at context editing, which provides strategies to manage conversation context automatically. It launched in beta on September 29, 2025. The first release handled your stale tool output case: it clears older tool results and tool calls as the conversation approaches token limits.

Thinking blocks were addressed about a month later. On October 28, 2025, context editing gained thinking block clearing, identified as `clear_thinking_20251015`, which manages thinking blocks automatically. Note that the date inside the identifier differs from the announcement date, so copy the name exactly. Between these two capabilities, context editing covers both kinds of buildup that you describe.